**We already use Workload Identity Federation with PS512. Does Claude Platform OAuth have its own algorithm list? Also, can I skip signing for local tests?**

The list for client assertions is the same one as in the Workload Identity Federation (WIF) reference, and `PS512` is on it. Claude Platform OAuth (beta) allows nine signing algorithms:

- `RS256`, `RS384`, `RS512`
- `ES256`, `ES384`, `ES512`
- `PS256`, `PS384`, `PS512`

Unsigned test tokens won't work, since `auth.claude.com` rejects the algorithm `none`. A shared-secret shortcut fails as well, because the HMAC algorithms `HS256`, `HS384` and `HS512` are rejected. Any other algorithm outside the nine gets the same treatment.